**Building the Google Cloud address for a deployment update**

To edit a Managed Agents deployment through Google Cloud (Anthropic managed), build a prefix and then append the regular API path. The prefix starts at `https://claude.googleapis.com/v1` and lists the project, then `locations/global`, then the workspace. The segment `/invoke` follows, and `/v1/deployments/` with the deployment's ID closes the address, so `v1` appears twice:

```
https://claude.googleapis.com/v1/projects/$ANTHROPIC_GOOGLE_CLOUD_PROJECT/locations/global/workspaces/$ANTHROPIC_GOOGLE_CLOUD_WORKSPACE_ID/invoke/v1/deployments/$DEPLOYMENT_ID
```

A POST to this address calls the beta Update Deployment endpoint.